Four engineers at a property-management startup each tune a different Claude feature: maintenance-request routing, lease summaries, tenant replies and listing translations. Their manager maintains a note of file paths to everyone's results page, and it is always out of date.

Each effort is a separate flow in the claude-api skill's `/claude-api hillclimb` eval loop, with its own directory under `.claude/hillclimb/` and its own `report.html`. When several flows run in parallel, the full viewer can write an `index.html` that links every child flow's report:

```bash
node <skill-dir>/shared/evals/report/build-report.mjs --index .claude/hillclimb/
```

The argument is the parent directory that holds the flows, and `<skill-dir>` stands for the skill's base directory. The script also runs under `bun`. The `--index` option is a feature of the full viewer, `build-report.mjs`, so a setup with only `build-report-lite.mjs` on disk cannot rely on it.